**A style guide attached to every review request**

An editing tool might include the same PDF style guide each time it asks Claude to review a draft. With base64, each of those requests carries the encoded file inside it. Repeated use, or simply a wish to skip the encoding overhead, points to the Files API: upload the guide, then reference its `file_id`. Check the platform first, because `file_id` sources on Microsoft Foundry require a Hosted on Anthropic deployment, while Amazon Bedrock, its bedrock-runtime variant and the Google-managed offering on Google Cloud take only base64.